**My recordings are full of "ums", dead air and retakes. I assume Cardboard only trims clips and I'd still clean that up by hand?**

That assumption is mistaken, going by Cardboard's listing in the Claude marketplace. The listing says this AI video editor can remove pauses, filler words and bad takes. It also describes two related abilities. One is finding the exact moment someone said something. The other is dropping in stock or archival B-roll, meaning supplementary footage, where it fits. The resulting edit plays in the chat, so you can check the cleanup before exporting.